**Searching the session JSON for a workspace turns up nothing**

Fields such as `id`, `status` and `environment_id` appear in a Claude Managed Agents session response, but no field names the workspace. That gap matters when code assembles the Console trace link, `https://platform.claude.com/workspaces/{workspace}/agents/sessions/{session_id}`, since the link must carry the workspace of the API key. If the key belongs to the org's Default workspace, `default` works. Otherwise the missing piece is the workspace ID, and there are two ways to get it: copy it from the URL bar while in the Anthropic Console, or expose it as a config value alongside the API key.